**Output token limits for Opus 4.6 and Sonnet 4.6 in Claude Code**

*Quick one: what did Claude Code's March 2026 update do to max output length? I remember 64k and 128k but can't recall which number belongs to what.*

Both figures come from Claude Code 2.1.77, released March 17, 2026. The 64k number is a default: that release increased the default maximum output token limit for Claude Opus 4.6 to 64k tokens. The 128k number is a ceiling: the upper bound rose to 128k tokens for both Opus 4.6 and Sonnet 4.6. So for Opus 4.6, the release set a 64k default and a 128k upper bound. Sonnet 4.6 shared the 128k upper bound, while the 64k default was announced for Opus 4.6.